`gcloud auth application-default login` sets application default credentials, and it is part of the fix when Claude Code on Google Cloud's Agent Platform reports `Could not load the default credentials`. Before running it, confirm that two environment variables are set in your shell: `ANTHROPIC_VERTEX_PROJECT_ID` and `CLOUD_ML_REGION`. With both in place, run:

```bash
gcloud auth application-default login
```